# Five wrong assumptions about Managed Agents webhook events

Event names in Claude Managed Agents webhooks (beta) can suggest behavior that the events do not have.

**"`session.status_run_started` marks the beginning of a session."** It fires on every transition to `running`, so one session can produce it many times. Counting it overstates the number of sessions. It corresponds to `session.status_running` on the session's event stream. The related `session.status_rescheduled` webhook is no sign of a dead session either: a transient error occurred and the session is retrying automatically.

**"A session over budget keeps sending reminders."** A session that reaches its budget pauses and emits `session.budget_reached` at most once for each budget value. The event is armed again only when the budget changes.

**"A finished subagent terminates."** In a multiagent session, a subagent that completes its work goes `idle`, and no `session.thread_terminated` follows. The webhook for an agent that waits for input is `session.thread_idled`. An advisor thread is an exception, since it terminates when its consultation completes.

**"Archiving a session terminates the primary thread, so a thread event reports it."** `session.thread_terminated` applies to child threads only, when they are archived or exhaust their retries. The primary thread's end shows up solely as `session.status_terminated`, which covers both archival of the session and unrecoverable errors.

**"Starting a deployment by hand is a good way to test run webhooks."** Manual runs emit no `deployment_run` events at all. Only scheduled runs do. For those, `data.id` holds the run ID, and the value is the same on `deployment_run.started` and on the `deployment_run.succeeded` or `deployment_run.failed` event for that run, which is how a handler pairs them.